**Delete token and Regenerate**

**Delete token** and **Regenerate** are the two controls beside the token in the API trigger's panel of the **Edit scheduled task** dialog, for Claude Code cloud scheduled tasks (research preview). Each task has its own token, which can trigger that task only. **Delete token**, the trash icon next to **Regenerate**, turns off API access and removes the API trigger. **Regenerate** rotates the token: the previous one stops working and the new one is shown once. Both act immediately.